**Troubleshooting: errors when deleting a Connector Request Block**

This entry covers `DELETE /v1/organizations/connector_request_blocks/{directory_connector_id}`, the beta Claude API endpoint that removes an organization's block on one directory connector so that members can request it again.

*Symptom: the call returns `404`.*

Two documented causes share this status, so check both.

- **The beta header is missing.** Each request has to send `anthropic-beta: ce-connectors-2026-09-16`. Without it, the API answers `404` exactly as it would for an endpoint that does not exist. Inspect the outgoing headers and confirm that this value is present.
- **There is no block to remove.** The endpoint returns `404` whenever the connector is not blocked. This includes a connector whose block was already removed, so repeating a deletion that succeeded gives `404` the second time.

Rule out the header first. A `404` on a request that lacked the header says nothing about whether the connector is still blocked.

*Symptom: the call returns `403`.*

Look at `error.details.error_code` in the response body. The error code listed for this endpoint is `sandbox_egress_restricted`, which comes with HTTP status 403. The general HTTP errors that any method of the Claude API can return are possible here too.

*Question: can this organization use the endpoint at all?*

Confirm the organization type before debugging further. The endpoint is part of the Connectors API, a beta offered solely to Claude Enterprise organizations. It is unavailable to Claude Platform (Claude Console) organizations, and it is also unavailable to any organization that has HIPAA readiness enabled.